# Incident review: a 400-case eval that had to be run again

**Summary.** A team evaluating its Claude-powered research assistant completed a 400-case run and then could not report on it. Two runner defects were responsible, and a pilot run would have exposed both.

**What happened.** The runner printed a plausible score on its first few inputs, and the team launched the full set on the strength of that number. When reporting began, `usage` was zero on every row, and one guardrail field that the team had chosen to track was absent everywhere. Neither could be reconstructed from what had been saved. While tracing the problem, an engineer also noticed that the runner built its own Claude API request from the app's system prompt and model string.

**Cause 1: nobody opened a result row.** A newly built runner should be run once as a pilot, on the full input set when that is cheap and on a handful of inputs otherwise. Before any metric is computed, someone reads the row that the runner wrote. The printed score says nothing about which fields were recorded, and a field that is missing or zero in the pilot will be missing or zero on all N cases.

**Cause 2: the app was bypassed.** The hand-built request skipped the assistant's context assembly, tool wiring and retry logic. The score therefore did not describe the application that the team deploys.

**Corrective actions.**

- The runner now invokes the application itself instead of rebuilding the API call.
- A pilot of five inputs precedes the full run.
- The full run is blocked until one pilot row is complete: `model`, `usage`, the trace file and every chosen guardrail field are present and non-trivial.